Gareth administers developer tooling for his company. Two tickets arrive about Claude Code. One engineer says her `API_TIMEOUT_MS` in `~/.claude/settings.json` is being overridden. Another put OpenTelemetry exporter variables in his repository's `.claude/settings.json` and sees no effect.

The first case is settings precedence, the order in which Claude Code combines settings files. `env` values obey that order, so the entry Gareth deployed in managed settings beats the same variable in a user or project file. Changing her value means changing the managed entry.

The second case is a restriction. Project settings and local settings (`.claude/settings.local.json`) are not allowed to set certain variables, including `CLAUDE_CONFIG_DIR` and the OpenTelemetry exporter variables. Some OpenTelemetry off values are an exception and still apply from those files.